Before connecting GitHub to Claude, some users need to check which account they are signed in with and whether their single sign-on (SSO) session is active. The connection should be made from the managed account, with the SSO session live at that moment. This guidance for Claude's GitHub integration applies to organizations that use GitHub Enterprise Cloud with Enterprise Managed Users (EMU).